**Will I need to rename or restructure my system prompt and model settings for Claude Managed Agents? I'd rather not rewrite a prompt we spent weeks tuning.**

The fields are the same ones you use with the Messages API, and you keep control of both. Their location changes: in Claude Managed Agents (beta), the system prompt and model are set on the agent definition.

In a Python Messages API loop, `model="claude-opus-5-6"` appears in the `client.messages.create()` call that runs on every turn. After migrating, it goes into `client.beta.agents.create()`, and your prompt becomes the `system` string on that same agent. Sessions then point at the agent by ID and version. Confirm that your model ID is one that Managed Agents supports before you move it over.